**Q: Does the prior auth skill leave anything an auditor could read? Where does it go?**

A: Yes. Step 5b of the Intake & Assessment subskill in the Prior Authorization Review skill (anthropics/healthcare repository) generates an audit justification document. It is a detailed, human-readable Markdown report meant for regulatory compliance and review, and Claude writes it to `outputs/audit_justification.md`. A footer at the end of the document gives a timestamp and the system version. Claude tells the user "Generating audit justification document..." when it begins, and after writing the file it displays "Audit justification document created - outputs/audit_justification.md".